**Questions and answers: people and Claude at etoro**

*What did etoro do with Claude?*
According to Anthropic's case study, the trading and investing platform etoro rebuilt its mobile app and built a new desktop platform for active traders in 2026, largely with Claude. It then brought that way of working to its internal agents and its brand.

*Did agents build the desktop platform alone?*
They worked autonomously on the first stage. For etoro Edge, founder and CEO Yoni Assia said, "We ran a process where agents built the whole skeleton of the app autonomously for one week, before we (aided by our agents) took over and refined it." From May to the July launch, three engineers and Claude carried it through thousands of commits. Usage had risen every month since launch when the case study was written.

*Does etoro admit to errors by Claude?*
Assia acknowledged that Claude is "sometimes confidently wrong about our own conventions." The case study says tests, code review, and staged rollouts catch such slips before shipping.

*Where do etoro's internal agents work, and why are they trusted?*
More than 20 agents built on Claude Code work alongside architects, IT operations, DevOps, banking, finance, and marketing. Each has a separate identity, memory, and sealed environment, which the case study says lets a regulated company trust them. Assia said the neo-banking and marketing agents "can't touch each other's world, by architecture, not by promise."

*What happened to marketing staff during the "Know better" rebrand?*
"AI didn't replace anyone," Assia said. "It gave etoro's marketing team better tools." etoro held that an AI-first product can only be sold by a company using AI on its own work. In that project, compliance was built into how the work was made instead of being a final legal pass.